Marcus teaches an evening programming class and wants a tiny demonstration that a Claude Code slash command can run shell commands and pull the results into its prompt. He needs something students can create in a minute and check by eye.

The testing-strategies reference of the command-development skill (plugin-dev plugin, anthropics/claude-plugins-official) builds such a sample for its bash execution test. The `allowed-tools` line in the frontmatter permits `echo` and `date`, and the inline !` syntax runs each one:

```bash
cat > .claude/commands/test-bash.md << 'EOF'
---
description: Test bash execution
allowed-tools: Bash(echo:*), Bash(date:*)
---

Current date: !`date`
Test output: !`echo "Hello from bash"`

Analysis of output above...
EOF
```

Students then run `/test-bash` in Claude Code. They verify three things: the date appears correctly, the echo output appears, and the debug logs contain no errors.